**What Claude Mythos 5.2 is**

Claude Mythos 5.2 is the same model as Claude Fable 5.2, offered to organizations in Anthropic's Cyber and Life Sciences Verification Programs. Anthropic describes its audience as "cyber and life sciences organizations in our verification programs." It was announced together with Fable 5.2 in one claude.com changelog entry, which also reported that Claude Security now scans with it.